With async tools, a Claude Messages API feature in which a slow call's outcome is sent after an immediate first answer, three activities stay open to Claude while the tool runs. A supported model such as Claude Haiku 5.5 can call the other tools your application offers, it can tell the user what is going on, and it can reply when the user sends a new message.